The voice data opt-in prompt in Claude for iOS and Android appears after a user's first voice conversation. It asks whether to allow Anthropic to use the user's voice chat data. Tapping "Allow" opts in to sharing voice recordings, and tapping "Not now" leaves sharing off. Sharing is available on Free, Pro, Max, and Ultra plans, but not on Team or Enterprise plans or to organizations with zero data retention (ZDR).